Free space, caches, stale worktrees and LaunchAgent state together make up a disk hygiene snapshot of a Mac. For a user of the MSApps Mac Agent Hygiene plugin, which is listed in the Claude marketplace for Macs that run Claude Code agents, that snapshot comes from a single command included with the plugin:

```
/hygiene-status
```